**A notice on a developer's Mac, and nothing in the logs**

Dana runs IT for a logistics company. A developer sends her a screenshot of a message in his coding session, yet her collector recorded nothing about it.

The message is the **Claude Code notice**. In Claude Desktop 18.19841.1 and later, a local Code session shows it when the sandbox, which limits shell commands, is on but doesn't start on a macOS or Linux device. Shell commands then run without the sandbox's limits. The collector gets no event for this, which explains Dana's empty logs.

She shouldn't treat a session without the notice as proof of sandboxing. Commands can still run unsandboxed with no notice, for example on Windows. The notice is also absent where every shell command fails because `bubblewrap`, a package the Linux sandbox needs, can't start.